OpenTelemetry tracing of Managed Agents is listed as available on three platforms only: the Claude API, Claude Platform on AWS and Claude Models on Google Cloud (Anthropic managed). On those three it covers all Claude models. OpenTelemetry is a vendor-neutral tracing standard, and for a Managed Agents session it yields spans, or individual steps, for things like Sessions API requests and agent turns. The four remaining platforms list tracing for the Messages API alone.